An organization may find certain Microsoft 365 write tools unavailable to Claude if it adopted the connector before write tools or the Teams write tools existed. Waiting isn't required: an admin can pick a setting per tool under Organization settings > Connectors, where Always allow switches the tool on immediately. Tools left unchanged move to Always ask on or after December 9, 2026, except when the entire connector is set to Blocked. HIPAA-enabled organizations are excluded from these changes. Until at least that date, unchanged tools remain blocked by default.